# Self-test: match the need to the Cargo feature

Some parts of the Anthropic Rust SDK (in beta) are available only after you turn on a Cargo feature with `cargo add anthropic --features <feature>`. Answer each question before reading on.

**1. Your code calls both `bedrock-mantle` and `bedrock-runtime`. How many features do you enable?**
One. The `bedrock` feature covers both Amazon Bedrock endpoints. The modules differ: `bedrock_mantle` for `bedrock-mantle` and `bedrock` for `bedrock-runtime`.

**2. Is `bedrock` the feature for Claude Platform on AWS?**
No. That platform has its own feature, `aws`, and its own module, `aws`.

**3. Spell the feature and the module for Claude Models on Google Cloud (Anthropic managed).**
The feature is `google-cloud` with a hyphen, and the module is `google_cloud` with an underscore. The Google managed offering uses `vertex` for both.

**4. What does Microsoft Foundry need?**
The `foundry` feature and the `foundry` module.

**5. Where do platform modules live?**
Under `anthropic::platforms`. With `vertex` enabled:

```rust
use anthropic::platforms::vertex;

let client = vertex::ClientBuilder::from_env()
    .region("global")
    .project("my-project")
    .build()?;
```

**6. You want one OpenTelemetry span per request. Which feature, and where do the spans go?**
Enable `opentelemetry-0_33`. The SDK emits the spans to the tracer provider that your application registers.

**7. Which feature lets tests run against a mock client?**
The `test-util` feature. With `anthropic::transport::mock::MockHttpClient`, you queue responses and inspect the recorded requests:

```rust
let api = MockHttpClient::new();
api.push_message(Message::mock("Hi!"));
let message = api.client().messages().create(params).await?;
assert_eq!(api.last_request().json()["max_tokens"], 1024);
```

The assertion assumes that `params` was built with `.max_tokens(1024)`.